**Q: What do I walk away with after running `/claude-api build-eval`? A checklist? A guide?**

You end up with an eval that runs. The command, part of the `claude-api` skill, conducts an interview: it asks you questions and works through sign-offs with you. Its goal is a runnable eval that you trust, not a document about evals and not a summary of the process.

In practice that means the three working parts for your Claude app: a set of input examples, a way to run the app against each of them, and a way to grade each output. Expect to take part along the way. You answer the questions, and you explicitly approve both the inputs and the grading method before anything is built on them.